The Airtable connector for Claude has one group of tools that write to Airtable and another that reads from it. For creating and changing data it offers `create_field`, `create_records_for_table`, `create_table`, `update_field`, `update_records_for_table` and `update_table`. For finding and reading data its tools include `list_bases`, `search_bases`, `list_tables_for_base`, `get_table_schema` and `list_records_for_table`. All of them appear in the connector's Claude marketplace listing.